Chart numbers 19 through 27, plus 35, are held open for 10 optional charts. The remaining 25 slots are required. The block from 01 to 18 runs from stock price and revenue through company overview, milestones, org structure, products, customers, margins, free cash flow, operating metrics, scenarios, market size and competition. The block from 28 to 34 holds valuation work: DCF sensitivity heatmap, DCF waterfall, trading comps scatter, peer multiples, football field, price target scenarios and historical multiples. This numbering plan is set by Task 4 (Chart Generation) of the initiating-coverage skill in Anthropic's `anthropics/financial-services` repository.